The `admin_setup_checklist_step_delegation_cancelled` activity in the Claude Compliance API records that the delegation of a Claude Enterprise admin setup checklist step was cancelled. Its `step` field is a string naming the checklist step whose delegation ended. The activity appears in the feed returned by `GET /v1/compliance/activities`, where the `activity_types[]` query parameter can select it:

```
GET /v1/compliance/activities?activity_types[]=admin_setup_checklist_step_delegation_cancelled
```